An hourly cron job that defines its agent at the top of the script produces 24 Claude Managed Agents agent objects a day, each abandoned after a single use, and waits on creation latency at every tick. Per-request handlers suffer in the same way. An agent is a persisted configuration meant for reuse, so the cure is structural: move creation out of the repeated code into a setup step that runs once, then store the resulting ID in config, an environment variable or a database. The call to relocate is `agents.create()`.